**Claude Code handles my files fine, but what do I use to hook it up to an outside service?**

Use MCP. In Claude Code, MCP is the extension that connects Claude to external services and tools, going beyond the built-in tools for file operations, search, execution and web access. The connections are made through MCP servers.

At session start, Claude Code loads tool names and server instructions from connected servers, and defers the full JSON schemas until Claude needs a specific tool. Tool search is on by default, so idle MCP tools use minimal context. Run `/mcp` to see each server's connection status and `/context all` to see how many tokens each loaded MCP tool uses. Claude Code reconnects to remote servers automatically if they drop, and you can disconnect any you aren't using.